The top-level `tools` parameter of a Claude API request must hold a definition for every tool that a custom tool search names in a `tool_reference` block. A custom tool search is a developer-written tool that looks up other tools for Claude, and its references carry only a `tool_name`. The referenced definitions normally have `defer_loading: true`, which keeps them out of the context window until they are discovered.